Priya leads a security team at a software company. A colleague at another firm mentioned having special approval from Anthropic for cybersecurity work, and Priya wants to know whether her organization can get something similar. She has been searching the Claude settings for a switch and has found nothing.

What she is looking for is one of Anthropic's verification programs. Anthropic offers several, including the Cyber Verification Program (CVP) and access to models that might not be generally available. The starting point is Anthropic's Verification Portal, where Priya can see which programs are open to her organization and submit an application. If the application is approved, Anthropic issues a "program" or "grant" to the organization. On a Claude Enterprise plan, grants become visible only after Anthropic has issued one, and the organization then has to assign it to people through a custom role.